`POST /v1/organizations/workspaces/{workspace_id}/service_accounts`, the Claude API's beta Create Service Account Workspace Member endpoint, also handles service accounts that are already explicit members of the workspace. In that case the call replaces the existing `workspace_role` with the value supplied in the request. A service account that holds `"workspace_admin"` and is sent again with `"workspace_user"`, for example, ends up as `"workspace_user"`.